**Q: First time wiring a tool here. I need something simple to test the quiet-agent reminder with. What does a minimal tool and its reply look like?**

**A:** Anthropic's Python example for that beta Claude API pattern uses a `read_file` tool. The definition has a `name`, a `description` and an `input_schema` with one required string, `path`:

```python
{
    "name": "read_file",
    "description": "Read a text file from the project.",
    "input_schema": {
        "type": "object",
        "properties": {"path": {"type": "string"}},
        "required": ["path"],
    },
}
```

For each `tool_use` block, the code reads the argument and builds a `tool_result`. `FILES` is a dictionary of paths to contents:

```python
path = str(block.input.get("path"))
results.append(
    {
        "type": "tool_result",
        "tool_use_id": block.id,
        "content": FILES.get(path, f"File not found: {path}"),
        "is_error": path not in FILES,
    }
)
```

`tool_use_id` takes `block.id`, and `is_error` is true for a missing file.